An infrastructure engineer, Kwame, doesn't sign in to Claude Code with a claude.ai account. A colleague rescued a plugin from the deprecated `claude-community` marketplace by adding its copy on claude.ai, but that route isn't open to Kwame.

His fallback is to find the plugin in another marketplace, meaning another plugin catalog. He looks in Anthropic's official marketplace, `claude-plugins-official`, or in the marketplace run by the plugin's author. The same advice covers people who do use a claude.ai account but find that the plugin isn't on claude.ai or doesn't sync.

After installing the new copy, Kwame disables the old one in his shell:

```
claude plugin disable <plugin>@claude-community
```

If the community copy was installed at project scope, he runs that in the project with `--scope local` to disable it only for himself.